A marketing coordinator named Tomás has to track a spring promotion across several channels. He knows what he wants to see, but he would rather not set up the columns, totals and status lists by hand.

He can describe the tracker to Claude and have it built with Claude Sheets, which became available in beta on November 10, 2026. Claude Sheets turns a prompt into a spreadsheet. Anthropic gives two examples of what a person might request: a campaign tracker and a hiring budget. Claude can build either one with four kinds of spreadsheet structure: tabs, formulas, formatting and drop-downs.

For Tomás, the step is to ask Claude for a campaign tracker. The result is a sheet that he and Claude can both go on editing. He needs a paid Claude plan, since the beta is offered on all paid plans.